Section 8 (Notification) is the final section of the Individual Contributor License Agreement v2.2 for Anthropic's claude-code-playground repository. In it, the contributor agrees to notify Anthropic, PBC of any facts or circumstances they become aware of that would make their representations inaccurate in any respect. Those representations include the statements that the contributor is legally entitled to grant the license and that each Contribution is their original creation.